**Gzip compression of large Claude Code requests**

Large requests that Claude Code sends to api.anthropic.com are compressed with gzip, and this holds for users who have telemetry disabled too. The October 14, 2026 release, version 2.1.300, made that change. Anyone who wants those requests sent uncompressed can switch the behavior off by giving an environment variable the value `0`. Its name is `CLAUDE_CODE_GZIP_REQUEST_BODIES`:

```bash
CLAUDE_CODE_GZIP_REQUEST_BODIES=0 claude
```